The Claude admin console and the bootstrap endpoint response are two places to correct a refused OpenTelemetry collector address (`otlp_endpoint`) for Claude for M365, the Claude add-ins for Excel, PowerPoint, Word, and Outlook. A correction in the Claude admin console takes effect the next time the add-in loads. A correction in the bootstrap response, the JSON body your bootstrap endpoint returns, takes effect when the add-in next loads or at its next scheduled call to the endpoint, before the response expires.